**So I set `ANTHROPIC_BEDROCK_REGION`, and I figured that would win over everything else, but the `ant` CLI doesn't seem to be using Bedrock. What's overriding it?**

Amazon Bedrock settings don't win over the others in `ant`, the Claude Platform CLI. Each of these takes precedence over them:

- `ANTHROPIC_API_KEY`
- an auth token
- a profile named with `--profile`
- Google Cloud settings
- Claude Platform on AWS settings
- Microsoft Foundry settings

To find out which credentials are in use, run:

```sh
ant auth status
```

Remove whichever setting is winning and the Bedrock region takes effect. Claude Platform on AWS and Amazon Bedrock are separate targets in the CLI, so a leftover `ANTHROPIC_AWS_WORKSPACE_ID`, which selects Claude Platform on AWS, also overrides your Bedrock region.